Cloud Audit Logs has gaps that matter when you set up Enterprise Frontier Safeguards (beta) on Claude Models on Google Cloud (Anthropic managed). These changes, made on the Data retention page of the Claude Console, are not recorded in it:

- changes to storage destinations
- changes to the policy for new workspaces
- changes to a workspace's storage, key, or Anthropic Human Review